`unavailable` is the `error_code` that the Claude API's tool search tool gives when a search couldn't run, whether it timed out or the service was unavailable. It is one of four defined values for tool search results. `invalid_tool_input` covers bad search input, such as a malformed regex or a pattern over the 200-character limit. `too_many_requests` signals that the rate limit for tool search operations was exceeded. The fourth, `execution_time_exceeded`, is defined but tool search doesn't return it, so timeout handling should key on `unavailable`.